**When I want a tighter shot in a QuickDesign segment, I should just tell the camera how to move in the prompt, yes?**

No. The QuickDesign UGC video pipeline says not to write camera-motion verbs in segment prompts for Seedance 2.0 reference-to-video. It offers two alternatives. One is to describe the first-frame composition, meaning how the shot looks when the segment opens. The other is to omit framing entirely on segments that should match the natural framing of the reference image. The rule concerns the camera and not the subject: the same pipeline recommends motion-verb action lines for what the person does in the closing segment, so that the clip has life.